An administrator of a Claude Enterprise organization who wants to see which directory connectors members can no longer ask for in claude.ai can retrieve the organization's blocks through the beta Connectors API. The list starts with whichever block was set last. The Claude API call for this is List Connector Request Blocks:

```
GET /v1/organizations/connector_request_blocks
```

Organizations outside Claude Enterprise cannot use it.